**`limit` and `page` on Get Plugin Usage**

`limit` and `page` handle pagination for `GET /v1/organizations/analytics/plugins` in the Claude API's beta organization analytics. `limit` sets the number of results per page, from 1 to 1000, and defaults to 100. `page` takes an opaque cursor, which is the value of the `next_page` field in a previous response.

```
GET /v1/organizations/analytics/plugins?limit=500
```